After a morning meeting, Daniel, an operations engineer at a publishing company, is asked to set up a place under the team's control where their agent can run its tools. The team already uses Claude Managed Agents, and his question is where to begin.

He starts in the Claude Console. What he has been asked for is a self-hosted sandbox, an environment the customer configures, where tool execution and the files it uses run instead of on Anthropic's infrastructure. A self-hosted sandbox is created from the Environments page in the Claude Console, so Daniel opens that page and creates one there.

The Environments page can list both kinds of environment, cloud and self-hosted. Self-hosted sandboxes were announced on May 19, 2026 as a public beta for API accounts.